The figures block is a required part of the evidence appendix in the `root-cause-capa` skill of Anthropic's Claude for Manufacturing plugin, following `shared/computed-figures.md`. It lists every limit, mean, ratio, count and cluster share stated anywhere in the output, each with the computation it came from. A claim that something is absent, such as no prior NCR (nonconformance report) or no maintenance event in the window, carries the query that returned nothing. The block stays on the internal side of the redaction diff that produces the customer version.